A student on a coding course is wiring up the camera and microphone buttons for a study-group app built with the Zoom Video SDK for Web. She has four buttons to connect and is unsure which object they should call. The video-sdk/web skill of the Zoom plugin, partner-built and kept in Anthropic's knowledge-work-plugins repository, puts all of these controls on the media stream, which she gets from `client.getMediaStream()` once the session has been joined. Video has a start and a stop call. Audio has four calls: start, mute, unmute and stop.

```javascript
await stream.startVideo();
await stream.stopVideo();

await stream.startAudio();
await stream.muteAudio();
await stream.unmuteAudio();
await stream.stopAudio();
```

Her camera toggle uses the first pair, her mute toggle uses `muteAudio()` and `unmuteAudio()`, and each call is awaited.